# Specification for a shared request builder targeting Claude Fable 5.2

Many teams send all Claude calls through one internal helper. These rules describe what such a helper does with settings inherited from Claude Opus 5 when the model is `claude-fable-5-2`.

**Rule 1: strip `thinking: {type: "disabled"}`.** Claude Opus 5 (at effort `high` or lower) and Claude Opus 4.8 accept the setting, while Claude Fable 5.2 returns a 400 error at any effort level. Callers who used it to save tokens get a lower effort level instead. They should also reconsider `max_tokens`, which covers thinking plus response text, and pick blocks by `type`, as in this Python line:

```python
text_blocks = [block for block in content if block.type == "text"]
```

**Rule 2: refuse forced tool choice.** A `tool_choice` of `any` or `tool`, valid on both Claude Opus models, is rejected by Claude Fable 5.2. Callers move to `auto` with an explicit instruction and `strict: true` tools, or to JSON outputs.

**Rule 3: apply the CMEK exception.** Where an organization uses customer-managed encryption keys (CMEK), Claude Opus 5 supports structured outputs and Claude Fable 5.2 doesn't. The helper removes `strict: true` and `output_config.format`. Rule 2 then narrows to `auto` plus the instruction, and the calling code validates tool input and output itself.

**Rule 4: treat `speed: "fast"` by surface.** For Messages API requests on the Claude API, the setting stays only if fast mode is available for the destination model, which is the case for Claude Fable 5.2, and cost is re-baselined against fast mode prices. Agent definitions in Claude Managed Agents lose the setting. The `fast-mode-2026-02-01` beta header may be dropped for Claude Fable 5.2, and requests that still carry it continue to work.